# Code review: plugin and marketplace keys in managed-settings.json

A pull request proposes this Claude Code managed settings file, the policy deployed to every developer's machine:

```json
{
  "strictKnownMarketplaces": "internal",
  "blockedMarketplaces": "public",
  "strictPluginOnlyCustomization": "yes",
  "enabledPlugins": []
}
```

All four values are invalid, and they don't fail in the same direction.

**`strictKnownMarketplaces`.** On Claude Code v2.1.277 or later this becomes an empty allowlist, so no marketplace source is admitted until it is fixed. When you rewrite it as a list, test any `hostPattern` regex: an entry that is invalid or can't be enforced is stripped, leaving the valid subset in force.

**`blockedMarketplaces`.** A wholly invalid value is dropped with a warning, since blocking every marketplace would hit sources the policy never named. From v2.1.277, one invalid entry is stripped and the rest are enforced. A `hostPattern` that doesn't compile is treated differently in this key: the entry is kept with a warning and blocks nothing until fixed, though marketplace restrictions stay active. Before v2.1.277, both marketplace keys are dropped whole when the value or any entry is invalid.

**`strictPluginOnlyCustomization`.** The string `"yes"` is neither a boolean nor an array, so v2.1.282 or later reads it as `true` and locks all four surfaces. If you switch to an array, check the spelling. An entry the running version doesn't recognize as a surface locks nothing, and a status note counts those entries.

**`enabledPlugins`.** The value must be a map of plugin IDs. On v2.1.282 or later, anything else is dropped whole with a warning, as is a map in which every entry is invalid. A single invalid entry is dropped with a warning and the others stay enforced.

Changes requested on all four keys.